# The computer toolset class, compared with the browser toolset

The Claude Python and TypeScript SDKs offer two toolset classes in beta. One serves the browser use tool. The other, `BetaAbstractComputerToolset20260801`, serves the computer use tool, through which Claude receives desktop screenshots and uses the mouse and keyboard. Python code imports it from `anthropic.tools.computer`.

A driver is a subclass that defines one method for each tool, for example `screenshot` or `left_click`. A partner's driver is the usual starting point. Developers who write their own can study the minimal example in the `computer-toolset` directory of the claude-quickstarts repository. It exists in Python and TypeScript, controls a desktop over VNC, and is not production code.

Three constructor options carry over from the browser class and are passed the same way: `configs`, `confirm`, and `tool_configs` (`toolConfigs` in TypeScript). Three browser features have no counterpart. The computer class has no URL policy, no file policy, and no state report.

The toolset defines 17 tools, and the subclass determines which are available. Any tool it implements is on by default, and any it omits is sent to the API as disabled. A driver with five methods thus exposes five tools, and the other twelve go out disabled.

Failure handling also has its own wording. Once a computer call fails, the tool runner, which is the SDK helper that runs the agentic loop, answers the later computer calls of that turn with this text:

```
Not executed: an earlier computer action in this turn failed.
```

Skipped browser calls receive a different text. A hand-written loop should answer skipped computer calls with exactly the string above.